A portfolio manager inherits a folder from a colleague who ran a competitor analysis on a drug. It holds several files, and he needs to know which one to read for the conclusions and which ones hold the working material.

The folder came from the asset-comps skill in Anthropic's anthropics/life-sciences repository, which defines four waypoint files, meaning files that store the skill's resumable state:

- `progress.json` handles loop control.
- `enumeration.json` belongs to Phase 1 and lists all competitors found.
- `findings.json` belongs to Phase 2 and accumulates the research findings.
- `competitive_map.md` belongs to Phase 3 and is the final output.

He should read `competitive_map.md` for the finished result; its Markdown structure is specified in `references/03-synthesis.md`. The two phase files in JSON show the competitor list and the evidence gathered before that.